**Q: Doesn't Programmatic Tool Calling force Claude to solve the whole task in one script? I'm worried about jobs where the second lookup depends on the first result.**

Claude is not limited to one script. With Programmatic Tool Calling (PTC), where Claude's code calls tools inside the code execution environment, Claude can read the stdout of one script and then write another. The Claude Cookbook example (November 24, 2025) shows claude-sonnet-4-6 doing this through the Claude API. Its first script found that 3 of 8 engineering employees (ENG001, ENG003 and ENG007) were over the $5,000 standard travel budget. After reading that output, it wrote a second script that called `get_custom_budget` only for those 3 employees to check for custom budget exceptions.